Anthropic's verification programs are the route to Claude Mythos 5.1, a model that is restricted to verified organizations. An organization requests access by applying to the program that covers its use case. The Cyber Verification Program is one example of these programs. Because the application goes to the program matching the intended use, the first step for a team is to identify which program covers its work.